A proposed contract edit, or redline, comes with the text it replaces, the exact new wording, a short explanation that can be shown to the other side, and a marker of whether it is a must-have or only nice to have. Claude is asked to produce that set for each YELLOW (Negotiate) and RED (Escalate) clause. The instruction is Step 6, titled Generate Redline Suggestions, in the `/review-contract` skill of the Legal plugin in Anthropic's knowledge-work-plugins repository.